# Worked Example: Repairing a Vague Agent Prompt

The system prompt design guide in plugin-dev's agent-development skill, written for people who build Claude Code plugins, identifies three common pitfalls and corrects each one using an illustrative agent that checks TypeScript type safety.

**Pitfall 1: vague responsibilities.** Lines like "Help the user with their code", "Provide assistance" and "Be helpful" are not specific enough to guide behavior. The repair names the actual work:

```markdown
**Your Core Responsibilities:**
1. Analyze TypeScript code for type safety issues
2. Identify missing type annotations and improper 'any' usage
3. Recommend specific type improvements with examples
```

The heading says "Your", which matches the guide's rule on voice: address the agent in the second person, as in "You will analyze...", and avoid both "This agent will analyze..." and "I will analyze...".

**Pitfall 2: missing process steps.** Given only "Analyze the code and provide feedback", the agent does not know how to analyze. A numbered process replaces it:

```markdown
**Analysis Process:**
1. Read code files using Read tool
2. Scan for type annotations on all functions
3. Check for 'any' type usage
4. Verify generic type parameters
5. List findings with file:line references
```

**Pitfall 3: undefined output.** "Provide a report" does not tell the agent which format to use. The repair defines a Type Safety Report with three parts, titled Summary, Issues Found and Recommendations. An entry under Issues Found looks like this:

```markdown
- `file.ts:42` - Missing return type on `processData`
```

These repaired pieces line up with the guide's smallest length tier. A minimum viable agent prompt is about 500 words and contains 3 core responsibilities, a 5-step process, an output format and a role description. The example supplies the first three, and the author would add the role description.